# Deciding which tools a healthcare organization connects to Claude Tag

Anthropic's Business Associate Agreement (BAA) does not cover Claude Tag, the Claude app that works in Slack channels. A healthcare organization can still use it for work that involves no protected health information (PHI), provided PHI never reaches a tool Claude can read. In a channel, Claude Tag connectors are the only way Claude signs in to tools outside Slack, so each one deserves a decision. This guide is not legal advice; review the setup with your legal and compliance teams.

| Tool | Decision |
|---|---|
| Code host, issue tracker, internal documentation | Connect, as long as the tool never holds PHI |
| Electronic health record systems, clinical systems, patient communication tools | Leave unconnected |
| Email and calendar | Assume they carry PHI, and leave unconnected until the compliance team confirms otherwise |

**Settle the reach before saving.** The first credential you add for a service from the **Claude's connectors** tab is active in every workspace and channel the moment you save it. A narrower reach has to be planned before the connector is added.

**Choose where the connector goes.** Add connectors inside bundles, and add each bundle to only those approved channels that need it. Keep bundles off the **Slack** page, because settings there apply to every channel in every connected workspace, including channels the connector was never reviewed for.

**Plan for human error.** Settings keep Claude away from unapproved channels and tools, yet a person can still type PHI somewhere Claude reads. Teach everyone in the workspace that patient information never goes in a public channel, a channel Claude has been added to, or a connected tool. Run your data loss prevention tooling on the approved channels to catch mistakes.